A sales operations analyst watches his company's contact form fill up faster than anyone can reply, and he wonders whether other firms hit the same wall. Anthropic did, according to Carl Johnson, a sales development leader there, writing on September 30, 2026. Under Anthropic's old inbound process, a buyer filled out the Contact Sales form, a business development rep (BDR) qualified the lead, and an account executive took it over. Johnson said this still works well when a team can talk to everyone interested. With tens of thousands of inbound requests every month, the BDR team couldn't keep up. Prospects sometimes waited multiple days for answers to simple questions about plan cost, seat minimums or HIPAA contract requirements, which the documentation and support articles already covered. Anthropic responded by building a buying agent on Claude Managed Agents (beta).